**Marketing cookies on Anthropic websites**

Marketing cookies help Anthropic market its Services more effectively to users whom Anthropic, its service providers and its business partners believe may be interested in using them. They have two further uses: they help supply Anthropic with aggregated reporting, and they help it know when marketing content has been shown to a user. Delivering the Services does not depend on Marketing cookies.